**`storage_verification_failed`: status, location, and next steps**

`storage_verification_failed` is the value of `error.details.error_code` in the 400 error that the Admin API's activate request returns when a check on your Google Cloud Storage bucket fails. The request targets an External Storage, Anthropic's record of a customer-owned bucket in Enterprise Frontier Safeguards (beta). Follow each `message` in `error.details.failed_checks`, then send the request once more. Applying the Terraform setup file again adds a 10-minute wait before that retry. When a `message` instructs you to create new External Storage, the new one is what you activate.